An amateur rocketry club's design assistant handles three depths of work: reviewing a parts choice, exploring many recovery-system options over a long session, and untangling one stubborn stability problem. The developer wants more reasoning at each step up.

The three upper effort levels of adaptive thinking on the Claude API match those jobs. Adaptive thinking lets Claude determine whether to reason and for how long, and effort steers that choice.

- `high`: Claude thinks on most requests that gain from it, going deep on complex ones.
- `xhigh`: built for long exploration, with thinking that comes more readily and runs deeper than at `high`.
- `max`: the readiest and deepest thinking, with `max_tokens` as the only limit on its length.

From `high` upward, Claude is more likely to use all of `max_tokens`, so the developer should leave room in that limit. None of these levels guarantees a thinking block.